The OUTPUT FORMAT part of the Claude Cookbook's rubric for Outcomes, a beta feature of Claude Managed Agents, dictates how the grader agent writes feedback on a research brief. A scoreboard line comes first. Each failed coverage item then gets its own bullet naming the item and the bar it missed, in one sentence at most. Failed citations follow, one bullet each with the same length limit. The scoreboard line and the citation bullet look like this:

```text
Coverage N/7. Citations M/K verified.
[n] domain - REASON. <what's wrong and what to do>
```